**Decision guide: which config-guide file answers an @Claude question?**

The `config-guide` skill belongs to claude-tag-troubleshoot, a Claude Code plugin for setting up and debugging @Claude, the agent that answers when tagged in a connected chat surface.

**First, check whether the skill applies.** It is intended for these questions:

- How do I set up @Claude?
- How do agent scopes, agents or profiles work?
- How does configuration inherit across workspace and channels?
- How do I add a GitHub repo or a connection?
- What is the best practice for read versus write access?

**Next, pick the file.** The skill's `SKILL.md` is an index that tells Claude to read the reference file relevant to the user's topic. Each of the five files is short and self-contained, and each is stored beside `SKILL.md` in one directory.

- If the question concerns agents, agent scopes, the resolution chain or per-field inheritance, the file is `agents-and-scopes.md`.
- If it concerns identity profiles, scopes, rules, credentials or repo permissions, the file is `identity-profiles.md`.
- If it concerns presets, connections (OAuth / MCP) or how to install one, the file is `connections-and-presets.md`.
- If it concerns GitHub repositories or custom instructions, the file is `github-and-instructions.md`.
- If it concerns profile layout, read-only versus read/write access, or rollout, the file is `best-practices.md`.

Repository questions can land in two places. GitHub repositories as a topic are indexed under `github-and-instructions.md`, whereas repo permissions are indexed under `identity-profiles.md`.